`BetaManagedAgentsAlwaysAllowPolicyParam` is a beta struct whose only field was a one-value `Type`. In v2 of the Claude API Go SDK (API version `2026-10-21`) that field is a constant, and structs of this kind now come with a constructor. Where the struct is a member of a union, a pointer to the empty struct is also valid:

```go
// Constructor
anthropic.NewBetaManagedAgentsAlwaysAllowPolicyParam()

// Union field
OfAlwaysAllow: &anthropic.BetaManagedAgentsAlwaysAllowPolicyParam{}
```